**Vim mode question: I undo my prompt back to nothing with `u`, press ←, and Claude Code wants a second press before switching to the agents screen. Why?**

Claude Code v2.1.221 added that confirmation. On an empty prompt, `←` switches to agent view, the research-preview screen listing your background sessions. With vim editor mode on, a `←` pressed right after `u` undoes the prompt back to empty asks for the same confirmation you get after deleting the text or moving through prompt history. The switch happens only on the second press.

Before v2.1.221, a `←` following that undo switched immediately. The release brought the `u` case in line with the deletion and history cases, which already asked for confirmation.